Before a big release of her payments service, Ingrid wants pull requests examined more thoroughly than usual, and she needs to know which setting controls what.

The Claude Security plugin's GitHub Action has three effort inputs:

- `scan_effort` is the scan's tier: `low`, `medium` or `high`, with `medium` as the default.
- `change_scan_effort` is `low` by default. `high` searches pull requests harder, overrides `scan_effort` there, and costs more.
- `model_effort` is the lead session's effort: `low`, `medium`, `high`, `xhigh` or `max`, defaulting to `high`.

For her goal, Ingrid accepts the higher cost and sets:

```yaml
        with:
          change_scan_effort: high
```

A separate input, `scan_agents`, sets how many scan agents may run at once. It takes a whole number from 1 to 256, and the default is 8.